Priya coordinates a remote design agency, and a new contractor has asked whether the AI assistant the team relies on is available where he lives. Until now she has answered such questions by messaging colleagues abroad and asking whether it loads for them, which is slow and settles only one country at a time.

Claude, Anthropic's assistant, is accessible in a defined set of supported locations, and Anthropic publishes that set. The Claude Help Center article titled "Where can I access Claude?" names each country or territory individually, from Albania to Zimbabwe. Priya can open that article and look for the contractor's location by name. Some entries use a form she might not try first, such as "Czechia (Czech Republic)", "Türkiye (Turkey)" or "Republic of Cyprus", so she should check alternative names before concluding that a place is missing.